**When debugging an agent's odd answer, can I treat the MCP result our server kept as an exact record of what the model had in front of it?**

No, the two can differ. A self-hosted Claude Managed Agents server stores up to 8 MiB of a result from a Model Context Protocol (MCP) tool, but long results are shortened, and the model might read only part of what was stored. A detail that appears in the stored result may not have been in the portion that the model read.

For a long result, then, finding the answer in storage doesn't prove that the model saw it. The stored amount is something you can reduce by lowering `mcp.max_result_bytes` in the MCP server settings. Responses over 8 MiB are a different case: they are refused, and the model reads an error.